Network and device conditions determine whether video in a Zoom web integration runs in WebRTC mode (the primary mode) or WebAssembly mode (the fallback mode). The selection is automatic and is made by Zoom's web SDK v2. That behavior is stated in the guide on HD video resolution that comes with the partner-built Zoom plugin for Claude in anthropics/knowledge-work-plugins.